**Code review: token rotation for a mounted GitHub repository (Claude Managed Agents, Java)**

The change under review replaces the GitHub token of a repository mounted on an existing Managed Agents session. The session holds two repositories, `https://github.com/org/frontend` at `/workspace/frontend` and `https://github.com/org/backend` at `/workspace/backend`. The submitted code:

```java
client.beta().sessions().resources().update(session.id(), ResourceUpdateParams.builder()
    .authorizationToken("ghp_your_new_github_token")
    .build());
```

**Comment 1: the approach is right.** A mounted repository is a session resource, and updating that resource through the beta `sessions().resources()` API is how its authorization token gets rotated.

**Comment 2: the first argument is wrong.** `update(...)` expects the resource ID there. The session ID belongs in the params, set by `.sessionId(...)` on the builder of `ResourceUpdateParams` (package `com.anthropic.models.beta.sessions.resources`).

**Comment 3: the resource ID has to be looked up.** Calling `resources().list(session.id())` returns what is attached to the session. Convert an entry using `asGitHubRepository()` and read `id()`.

Suggested version:

```java
var listed = client.beta().sessions().resources().list(session.id());
var repoResourceId = listed.data().get(0).asGitHubRepository().id();

client.beta().sessions().resources().update(repoResourceId, ResourceUpdateParams.builder()
    .sessionId(session.id())
    .authorizationToken("ghp_your_new_github_token")
    .build());
```

**Comment 4: one update addresses one repository.** Each repository on a session is its own resource with its own URL, mount path and token. The suggested code takes only the entry at index 0. If both the frontend and the backend need the new token, repeat the update with each resource ID.